**Q: What ways of approaching a market category does the competitive-brief skill in Anthropic's marketing plugin suggest? I'm new to positioning work.**

The competitive-brief skill, part of the marketing plugin in Anthropic's `anthropics/knowledge-work-plugins` GitHub repository, lists four category strategies. A company can create a new category, reframe the existing category, win the existing category, or niche within the category. Creating a category comes with a condition attached: the skill recommends defining and owning a new category if you do something genuinely different. It also labels that route "high risk, high reward." The other three options all work inside a category that already exists. The skill runs when a user types `/competitive-brief` or asks for a competitive analysis, competitor research or a market comparison.